**Q: If I run the planning command in the Celigo plugin for Claude, it sets up the integration in Celigo for me, doesn't it?**

It does not. The `/celigo-plan-integration` slash command is described in the Celigo plugin's Claude marketplace listing as "Design only; creates nothing." What the command does is plan a new Celigo integration from requirements, namely the systems, the data, the schedule, and the error handling. Its output is a bottom-up build order for that integration, and no Celigo resources are created by running it.